Forgetting to put your Anthropic organization ID on a key has a visible result during setup of customer-managed encryption keys (CMEK): the key does not pass Anthropic's check. The ID is what ties the key to your organization, except on Claude Platform on AWS, where the AWS account named in the key policy is used instead. The failure appears when you click **Verify**, or **Add** if you are on Claude Enterprise.